**Remove this scope doesn't remove Claude from the channel**

**Remove this scope** deletes a Slack channel's Claude Tag data but leaves Claude in the channel. Claude keeps responding where the channel's workspace has its own setting on, or where the workspace has no setting of its own and the **Slack** page's setting is on. When tagged again, Claude starts fresh under the access it inherits from the workspace. To stop Claude as well, first run this in the channel:

```
/remove @Claude
```